Seven meetings sit on Hannah's calendar for tomorrow. She leads a design team, and a list in time order doesn't tell her which meetings are fine and which will catch her unprepared.

Claude in Chrome, Anthropic's extension for letting Claude act on web pages, gives her a view sorted by what needs attention. She opens Google Calendar on tomorrow's date and Gmail in a second tab, logged into both, and asks for a quick prep summary of the day. Claude reviews each meeting and groups the results. A summary can list external meetings that need prep, with context such as a related email thread or an unopened deck; meetings with missing logistics, each with a suggested fix such as an available room; and meetings that are ready to go with no action needed.